**Which secret goes with which MCP server in Claude Managed Agents?**

When an agent declares several MCP servers, such as GitHub and Linear, the server's URL determines which secret applies to it. Refreshing those MCP secrets happens automatically. A developer can write a secret into storage but cannot retrieve its value afterward, since the storage is write-only. These are the properties of vault credentials in Claude Managed Agents, which are created through `vaults.credentials.create()`.